**Two features called dynamic workflows**

The name appears in two products. In Claude Code, it refers to that product's own `Workflow` tool. In Claude Managed Agents (beta), it refers to a capability configured on the agent you build, which lets that agent write programs the server runs with many agents. To give a Managed Agents agent this ability, the Claude Code tool is not what you use; set `multiagent: {"type": "multiagent_20261001", "workflows": {"type": "enabled"}}` on the agent.